Blank white rectangles in place of the product photo and headline, inside an otherwise professional-looking template, point to a missing field value or to an `asset_id` that doesn't exist. Canva autofill gives no warning in these cases and simply renders empty placeholders. Half the designs in a run can come back this way if product photos weren't uploaded first. The behavior is described in the gotchas file for social-content-engine, a skill in Anthropic's small-business plugin.